Split documents at their headings so that every chunk holds a single subheading's content, embed each document, and retrieve by cosine similarity to answer the query: these three steps form the starting pipeline in the September 2024 Claude Cookbook guide to Contextual Retrieval, where it establishes a baseline for retrieval performance. The guide calls this approach Basic RAG (Retrieval Augmented Generation) and notes that many in the industry refer to it as "Naive RAG".